`setting_sources=[]` in `ClaudeAgentOptions` keeps a run of the Python Claude Agent SDK self-contained. Since claude-agent-sdk 0.2, the SDK otherwise loads the user and project settings of Claude Code, namely CLAUDE.md, MCP servers and hooks, just as the interactive CLI does. Passing the empty list prevents that loading:

```python
ClaudeAgentOptions(model="claude-opus-5-5", allowed_tools=["WebSearch"], setting_sources=[])
```